**Annotated payload: every field in a user profile webhook event**

Below is a sample event from organization webhooks, a beta feature of the Claude API. Delivery of user profile events isn't live: Anthropic doesn't send them, although you can register an endpoint for them and code against this format.

```json
{
  "type": "event",
  "id": "whe_4f2a9c1e7b3d5a8f0e6c2b9d1a7f3e5c",
  "created_at": "2026-10-15T17:02:41Z",
  "data": {
    "type": "user_profile.enforcement_action_opened",
    "id": "uprof_011CZkZCu8hGbp5mYRQgUmz9",
    "enforcement_action_id": "enac_011CZkZEq4TnWb7xLfRgPm2v",
    "organization_id": "org_011CZkZBj9RsYd3wNcHvKq6t"
  }
}
```

- **Outer `type`** is `event`, which doesn't tell you what happened.
- **`data.type`** names the event. `user_profile.enforcement_action_opened` means that Anthropic opened an enforcement action (a restriction or a ban) on a profile, and `user_profile.enforcement_action_resolved` means that one ended.
- **`data.id`** identifies the user profile. It is distinct from the outer `id`.
- **`data.enforcement_action_id`** identifies the action and begins with `enac_`.

Neither the action nor the profile is in the payload. To learn the details, request the profile that `data.id` names:

```
GET /v1/user_profiles/uprof_011CZkZCu8hGbp5mYRQgUmz9
```

The SDK equivalents include `client.userProfiles().retrieve()` in Java, `client.user_profiles().retrieve()` in Rust, and `client.user_profiles.retrieve()` in both Python and Ruby. If the request returns `404`, the profile was deleted.

On the retrieved profile, `enforcement_status` gives a one-word summary. It reads `banned` while a ban is open, `restricted` while some other action is open, and `unrestricted` when nothing is open. Handle any value outside those three as though it were `restricted`.